**Choosing between `entryId` and `apiKey` on Android**

An Android app integrating Zoom Contact Center needs the right identifier for what it is building. Scheduled callback and campaign mode call for `apiKey`, and chat, video and ZVA call for `entryId`. The partner-built Zoom plugin's `contact-center/android` skill, in Anthropic's anthropics/knowledge-work-plugins repository, directs developers to define the channel and identifiers with one type from the Zoom Contact Center SDK for Android:

```
ZoomCCItem
```